**Q: I `cd` into a linked git worktree myself, launch `claude` there, then `/fork`. I expected the copy to be told to branch off my work. It wasn't?**

That's expected for this setup. When you launch a Claude Code session inside a linked worktree of a repository that has a main working tree, the `/fork` copy starts in that main working tree. It follows the usual rule of creating its own worktree before making code changes, unless it edits in place, but it receives no instruction to base its branch on yours.

The branch instruction belongs to a different case, where the session moved into its worktree after it started. Both cases end the confirmation with `runs in the origin tree`, so that text alone doesn't distinguish them.